**Thinking is still on after `MAX_THINKING_TOKENS=0`**

When the zero value is already saved in Claude Desktop's Code tab and the model is Opus 5, check the effort level the session began with. That model requires `high` or a lower level in addition to the variable, and the choice must be made ahead of the session's start. If yours began above `high`, open a new session. With the current layout, open the model picker, pick the level listed under **Effort**, and then begin. The variable itself belongs in a saved local environment or the local environment editor:

```
MAX_THINKING_TOKENS=0
```